Every morning Ingrid, a QA lead, checks on the automated jobs that were due overnight. She wants to see quickly which ones went wrong or are waiting on her, and then find the reason for any failure.

Claude Code 2.1.334 improved scheduled task status in Claude Code on the web along these lines. The list of scheduled tasks can say three things about a cloud task's last run: that it failed, that it didn't run, or that it needs input. History can say why a run failed.

Ingrid's check has two steps. She scans the list for a task marked as failed, not run or needing input. For a failed one, she opens History, where the reason for the failure can appear.